**Recording who wrote a memory version on Amazon Bedrock**

The writer of a memory version can be one of several kinds of actor, so the beta Managed Agents API on Amazon Bedrock describes the writer with a union, a type whose value matches one of its members. The members include `BetaManagedAgentsBedrockSessionActor`, `BetaManagedAgentsPersonActor` and `BetaManagedAgentsRoleActor`, plus two more types. The union that gathers them is called `BetaManagedAgentsBedrockMemoryActor`, and the Claude API reference describes it with the words "Who wrote a memory version."